# Four wrong assumptions about the Claude API advisor tool

The advisor tool (beta, header `advisor-tool-2026-03-01`) lets the executor, the model in the request's top-level `model`, consult an advisor model named in the tool definition's `model`. Four beliefs regularly lead developers astray.

**"The block type tells me what came back."** It does not. Every consultation produces an `advisor_tool_result` block, whatever the advisor. The variation sits one level down, in `content`, which is `advisor_result` (`text`, `stop_reason`), `advisor_redacted_result` (`encrypted_content`, `stop_reason`) or `advisor_tool_result_error` (`error_code`). Branch on that inner type.

**"If I received a result block, the consultation worked."** A consultation that failed is reported in that same block. Its `content` is then `advisor_tool_result_error`, and `error_code` holds one of seven values: `max_uses_exceeded`, `prompt_too_long`, `too_many_requests`, `overloaded`, `unavailable`, `execution_time_exceeded` or `model_not_found`.

**"Any model can advise itself."** This holds for every supported executor but one. `claude-haiku-4-5` may run the request, yet no executor accepts it as the tool's `model`, not even another `claude-haiku-4-5`. An invalid pairing returns `400 invalid_request_error`.

**"The previous release is close enough to advise the newest one."** Executors `claude-fable-5-2` and `claude-mythos-5-2` accept just those same two IDs as advisor. Pairing either with `claude-fable-5-1` or `claude-mythos-5-1` returns a 400, as does any other choice. Seen from the opposite side, `claude-mythos-5-2` and `claude-fable-5-2` are the only two advisors that work with every supported executor.